**To start a new Code session from a link on mobile, I have to pass a repo and a prompt, right?**

You don't. On the Claude mobile apps for iOS and Android, the bare link opens the new-session composer in the Code tab:

```
claude://code/new
```

Prefilling is optional. Four parameters are available, and you can leave out any or all of them: `q` for the composer text, `mode` for the session mode, `repo` for a GitHub repository, and `branch` for a branch. The one dependency is that `branch` requires `repo`. Any values you do include must be URL-encoded, and the account needs Claude Code access for the link to work.